Picture a self-maintained verifier that fetches a checkpoint from the beta Access Transparency transparency log on February 9, 2027, and finds only an ECDSA signature. A checkpoint is the signed statement that commits to every entry so far. The missing second signature is no reason to reject it, since such checkpoints are to be accepted before February 12, 2027. Outside that allowance, a verifier able to check the second algorithm should insist on it too. That algorithm is ML-DSA-65.